**Runs, revisions and paragraph marks in Word XML**

Anthropic's docx skill has Claude record tracked changes by editing `word/document.xml` directly, and it describes three pieces of Word's markup that this depends on.

The first is the run, written `<w:r>`. Word spreads text over many runs, with revision ids and spell-check markers among the causes. As a result, a sentence that reads continuously on screen frequently does not exist as a contiguous string in the XML. The skill's `merge_runs.py` makes such text findable by combining adjacent runs that are formatted identically, altering neither content nor rendering. It can be pointed at an unpacked directory (`python scripts/merge_runs.py unpacked/`) or at a file (`python scripts/merge_runs.py doc.docx -o merged.docx`).

The second is the revision wrapper. An insertion is a run inside `<w:ins>`, and a deletion is a run inside `<w:del>`. Both wrappers take three attributes: `w:id`, `w:author` and `w:date`. The text element changes name within a deletion, where `<w:delText>` takes the place of `<w:t>`.

The third is the paragraph mark, whose deletion is recorded in the paragraph's properties:

```xml
<w:pPr><w:rPr><w:del w:id=".." w:author=".." w:date=".."/></w:rPr></w:pPr>
```

The skill glosses this as "merge this paragraph into the next". It does not by itself delete the paragraph's text. Removing a whole paragraph as a tracked change therefore takes two things together: the deleted mark shown above, and a `<w:del>` around every run in the paragraph. Position matters as well. The schema enforces the order of children inside `rPr`, and `<w:del/>` has to come ahead of the others.